**Q: We're comparing AI coding agents at my company, and I'm curious how others decided. Did Classmethod try alternatives before picking Claude Code, and what tipped it?**

Classmethod evaluated multiple AI agentic coding solutions first, and code quality decided the choice. The Japanese cloud integrator said it selected Claude Code because "the quality of the generated code was significantly superior to that of other products." That comparison is Classmethod's own judgment from its evaluation. The company also ran an initial pilot. According to Anthropic's customer story, Claude Code showed exceptional accuracy and faithfulness to instructions during that pilot, and the code it generated was practical and optimized for Classmethod's specific technology stack.